**Q: I recall that Anthropic's clinical-trial-protocol skill uses a looser cutoff than 0.05 when checking whether a treatment works differently across subgroups. Do I have that right?**

You do. The clinical-trial-protocol skill in Anthropic's life-sciences repository considers P < 0.10 suggestive of interaction, a more lenient level than 0.05 because of low power. The p-value belongs to the treatment × subgroup interaction term, which indicates whether the treatment effect differs between subgroups, in this regression model:

```
Outcome = Treatment + Subgroup + Treatment×Subgroup + [Covariates]
```

Forest plots accompany the test. They show each subgroup's treatment effect as a mean difference, odds ratio (OR) or hazard ratio (HR) with a 95% confidence interval, next to the overall treatment effect, so that consistency can be assessed visually.